A product manager reports that messages fail whenever she picks Claude Sonnet 5.5 in Claude Desktop on 3P (third-party deployments). The administrator sees that the LLM gateway returns a generic HTTP 403 for beta header values it doesn't know.

The values at issue are the per-turn control and thinking values in `anthropic-beta`: `per-turn-control-2026-07-01`, `thinking-token-count-2026-05-13` and `thinking-display-updates-2026-08-18`. How the session recovers depends on how the gateway or provider refuses one:

- **HTTP 400 or 422**: the session resends the request without that value.
- **HTTP 403 whose error message names the value**: the same retry happens, in Claude Desktop 19.39161.0 or later.
- **Any other refusal**: each message on those models fails.

A generic 403 falls in the last group. Messages fail until the administrator sets `toolSearchEnabled` to `false` and users quit and reopen Claude Desktop.